The claims ledger in the math-proof plugin's siege skill (`/math-proof:siege`) is a numbered list of claims marked PROVED, REFUTED or OPEN, kept by the judge sub-agent that directs each round of work on a mathematics problem. The plan brief, which is the judge's instruction text for planning a round, says to keep each ledger line to one sentence. Its reason is that the whole ledger travels verbatim into every later round and into the final proof assembly. The brief calls it "the one memory of this attempt that cannot fold away."